**Why stolen tokens are hard to spot**

Requests made with a stolen token look legitimate to the resource server that receives them, so the attacker gains access to protected resources. In Model Context Protocol (MCP) deployments such tokens can come from a client's stored tokens, a server's cache or a server's logs. Because exposure can occur at either end, version 2026-07-28 of the MCP authorization specification assigns the countermeasure to clients and servers alike. Each MUST follow OAuth best practices per OAuth 2.1 Section 7.1 and implement secure token storage.